**Sanity connector: starting new projects**

The Sanity connector for Claude is not limited to content that already exists. Its Claude marketplace listing says users can "set up entirely new projects – schemas, content, and configuration – just by chatting with Claude." The listing offers this as an alternative to working on current projects, where the connector is used for audits, document updates and releases. Its tool list includes `create_project`, `deploy_schema` and `create_dataset`.